# Four mistaken beliefs about Claude Managed Agents rate limits

Claude Managed Agents is in beta (beta header `managed-agents-2026-04-01`). Its endpoints have request limits that are easy to misremember, and each belief below is followed by the correction.

**"Every endpoint shares a single number."** There are two numbers. Create endpoints allow 300 requests per minute, and read endpoints allow 1,200 requests per minute. A create endpoint makes a new resource, while a read endpoint returns something that already exists.

**"Only new sessions count as creates."** Sessions are one example among several. Requests that create agents and requests that create environments fall under the same 300 requests per minute, which is the lower of the two limits. A script that creates 40 environments, 60 agents and 220 sessions in one minute has sent 320 create requests and is over the limit by 20, even though no single resource type reached 300.

**"Each of my applications gets its own allowance."** The limits are set for each organization. If an organization runs a customer-facing app and an internal batch job, their create requests are measured together against 300 per minute, and their read requests are measured together against 1,200 per minute.

**"These two figures are the whole picture."** An organization also has spend limits and usage-tier rate limits at the organization level. Those apply on top of the Managed Agents endpoint limits, so a capacity plan needs to account for them separately.